What does a Claude Managed Agents agent record about each MCP server it may use? A name and an address, with authentication omitted, since credentials belong in a vault that gets attached at session creation. In the Go SDK's beta API those two values are the `Name` and `URL` fields of a struct, and one such struct is added per server to the `MCPServers` slice of `anthropic.BetaAgentNewParams`. That struct type is `anthropic.BetaManagedAgentsURLMCPServerParams`.

```go
MCPServers: []anthropic.BetaManagedAgentsURLMCPServerParams{
    {Name: "github", URL: "https://api.githubcopilot.com/mcp/"},
},
```